Delivery to another customer is one of the threats that the TLS session of a Claude Enterprise MCP tunnel prevents. The session is encryption from Anthropic to your proxy through the tunnel, and within it Anthropic verifies the proxy's server certificate against your tunnel's certificate authority (CA) certificates. With the session in place, a fault in routing can't send your request to a proxy that belongs to a different customer.